"Checkout has been slow since this morning" is the kind of thing a real user reports, and it is about as much as a test prompt should give a troubleshooting agent built on the Claude API. Retrieving the logs and locating the relevant code is then the agent's job. Eval cases about diagnosing or fixing a problem are written this way under the rule that Claude Platform's eval health checklist names "symptom, not investigation."